Access Transparency rules change in exactly one place for a company that offers Enterprise Frontier Safeguards (EFS, beta) to its customers: the organization that carries the customers' traffic. This holds on Claude Platform, Claude Platform on AWS and Claude Models on Google Cloud (Anthropic managed). Access Transparency is the record of Anthropic personnel access to covered data. Your Anthropic account team can identify which organizations and workspaces have it.